Complimentary tickets at a regional theatre need the box-office manager's sign-off, even when Claude handles the request through a Go assistant. The developer is unsure how Claude finds out about a "no", and has started drafting an extra chat message to inject after each refusal.

With the beta tool runner in the Claude API Go SDK (`BetaToolRunner`, `toolrunner` package), the refusal travels as an ordinary error result. The approval check sits inside the tool's handler, before the work, and returns an error:

```go
if !approved(input.To) {
    return anthropic.BetaToolResultBlockParamContentUnion{}, fmt.Errorf("denied by the user: %s", input.To)
}
```

The runner passes that error back to Claude as a `tool_result` with `is_error: true`. Because the handler returns before reaching the ticketing code, no ticket is issued. The theatre's own `approved` function must be safe under parallel calls, and `MaxIterations` should stay set to bound the loop.